**Asking versus inferring in Claude 3 tool calls**

A model that lacks information needed for a tool call can either ask for it or supply a value itself. Among the older Claude 3 models, supplying it by inference was more typical of Claude 3 Sonnet, while requesting clarification was more typical of Claude 3 Opus. Both were likelihoods rather than fixed rules. An evaluation answer in the Claude Cookbook's retrieval augmented generation (RAG) guide, published July 2, 2024, drew this distinction, and it was written for those Claude 3 versions.